**Managing disposition sets in Zoom Contact Center**

To make a new disposition set with the Zoom Contact Center API, POST to `/contact_center/dispositions/sets`; to see the existing ones, GET the same path. Retrieving, updating or deleting a particular set calls for GET, PATCH or DELETE on `/contact_center/dispositions/sets/{dispositionSetId}`. The operation IDs omit the word "disposition": the Zoom plugin's rest-api skill in anthropics/knowledge-work-plugins lists them as `createSet`, `listSets`, `getSet`, `updateSet` and `deleteSet`.